# Glossary: operations and union types in the beta Memories API

This glossary covers terms from the beta Memories API for Claude Managed Agents memory stores. A union type, as used below, is a type whose value takes one of several listed forms.

**Memories API.** The set of five operations on memories: create, list, retrieve, update and delete. Their common path prefix is `/v1/memory_stores/{memory_store_id}/memories`.

**`BetaManagedAgentsMemoryListItem`.** One item in a List Memories response, and a union of two forms. An item is a `memory` (`BetaManagedAgentsMemory`), or a `memory_prefix` marker (`BetaManagedAgentsMemoryPrefix`) when `depth` is `1`.

**`BetaManagedAgentsErrorObject`.** A union of 12 error types. Nine have names beginning with `Beta` alone:

- `BetaInvalidRequestErrorObject`
- `BetaAuthenticationErrorObject`
- `BetaBillingErrorObject`
- `BetaPermissionErrorObject`
- `BetaNotFoundErrorObject`
- `BetaRateLimitErrorObject`
- `BetaGatewayTimeoutErrorObject`
- `BetaAPIErrorObject`
- `BetaOverloadedErrorObject`

The other three begin with `BetaManagedAgents` and have entries of their own below.

**`BetaManagedAgentsMemoryPreconditionFailedErrorObject`.** The error of type `"memory_precondition_failed_error"`, returned with HTTP status 409 when a request's precondition doesn't hold for the memory's current state. It omits that state, so the caller retrieves the memory to see its content and `content_sha256` before retrying.

**`BetaManagedAgentsMemoryPathConflictErrorObject`.** The error of type `"memory_path_conflict_error"`, returned with HTTP status 409 when a memory is created or renamed at a path that another memory uses or that overlaps another memory's path.

**`BetaManagedAgentsConflictErrorObject`.** The error of type `"conflict_error"`, whose `message` field is an optional string.